While sharing an encryption key with Anthropic for a museum's Claude-written audio-guide scripts, Omar notices that the Google Cloud dialog names his whole key ring as the thing being shared. He meant to share a single key.

He should back out. For Claude's customer-managed encryption keys (CMEK) on Google Cloud KMS, the grant is scoped to the key. In the Google Cloud console:

1. On the key ring details page, select the checkbox beside the key.
2. Open the **Permissions** panel and click **Grant access**.
3. Confirm that **Resource** shows the key, not the key ring or project.
4. Under **New principals**, enter `anthropic-cmek-client-us@gcp-anthropic-cmek-clients.iam.gserviceaccount.com`. Use only this address, never one received by email or chat.
5. Choose the role Cloud KMS CryptoKey Encrypter/Decrypter.
6. Click **Add another role** and choose Cloud KMS Viewer.
7. Click **Save**.